**"Continue with Google" in the Claude Console**

"Continue with Google" is the Claude Console login option that uses your Google account credentials. Clicking it opens a modal, a pop-up window, in which you enter your Google email address and password. Once the credentials are entered and you click "Next," you are authenticated into your Console account. It is one of two login options, the other being "Continue with email."